**Decision Guide: Locating and Grouping Tracked Changes**

When Claude redlines a Word file under the docx skill of the resume-generator demo (anthropics/claude-agent-sdk-demos), it makes several planning decisions before editing the XML inside the .docx archive.

**How should a change be located?** The skill lists four methods:

- If the document has numbered headings, use references such as "Section 3.2" or "Article IV".
- If paragraphs are numbered, use their identifiers.
- If the surrounding text is unique, use a grep pattern built on it.
- Where position describes the place well, use document structure, such as "first paragraph" or "signature block".

Line numbers from a markdown conversion of the document must not be used, since they don't map to the XML structure.

**Which grouping fits?** Four schemes are offered. Batches can follow document sections ("Batch 1: Section 2 amendments"), change type ("Batch 1: Date corrections", "Batch 2: Party name changes"), complexity (simple text replacements first, complex structural changes afterwards), or sequence and proximity ("Batch 1: Pages 1-3", "Batch 2: Pages 4-6").

**How large should a batch be?** Each holds 3-10 related changes and is implemented in a single script. The skill gives three reasons: errors are easier to isolate in a smaller batch, progress can be incremental, and this size remains efficient.

**Can line numbers from the XML be reused across batches?** They cannot. Every script run shifts the line numbers in `word/document.xml`, the file holding the main document contents. Claude is therefore told to grep that file immediately before writing each script, both to get current line numbers and to verify the text.